**I'm new to this. I need a process on AWS that runs through many steps over a long time and pauses at one point for a person to respond. Can Claude's AWS Serverless plugin help build it?**

Yes, that is the job of the AWS Lambda Durable Functions skill, which ships as one of three skills in the AWS Serverless plugin on the Claude marketplace. The listing says it enables building resilient, long-running multi-step applications, and it names three features: automatic state persistence, saga patterns and human-in-the-loop callbacks. The last of those matches the step where a person has to respond. To begin, you could adapt the listing's example prompt, "Build a durable function workflow with retry and checkpoint logic".